**Shell commands fail but the session is still alive**

When shell commands start failing in the middle of a non-interactive Claude Code session, one possible cause is that the folder the session works in has been removed. Removing it does not end the session. Commands can succeed again only once the directory is back in place. A program reading `stream-json` output gets a signal: a warning message appears when a turn begins and the directory is missing. This is how Claude Code handles a deleted working directory, both for `claude -p` runs and for Agent SDK sessions.